**Get Current Organization (Claude API, beta Organization API)**

Get Current Organization is an endpoint in the beta Organization API of the Claude API. It is called with the HTTP method `GET` on the path `/v1/organizations/me`, and it retrieves information about the organization that is associated with the API key used to authenticate the request. The path holds no organization ID, because the authenticated key determines which organization is described.

```
GET /v1/organizations/me
```